From v2.1.257 on, 268,435,456 characters is the most that Claude Code accepts on stdin without a newline when it runs non-interactively as `claude -p --input-format stream-json`. Input can pass that mark in two ways: the producing program never ends its messages with a newline, or a single message is bigger than the budget. In both cases Claude Code stops collecting input, exits with code 1, and leaves this text on stderr, with the limit written as `256M`: `Error: stream-json input carried over 256M characters with no newline`.